**`organization_on_hold`**

`organization_on_hold` is an error code that the Claude API can return from Retrieve Message Batch results, the `GET /v1/messages/batches/{message_batch_id}/results` endpoint that streams a batch's output as a `.jsonl` file. The response carries HTTP status 400, and the string `organization_on_hold` is the value of `error.details.error_code` in the body. It is one of three codes listed for this endpoint, next to `cmek_key_disabled` and `claude_code_key_creator_not_member`.